The Codacy plugin for Claude Code includes six skills. Their names are `codacy-analysis-cli`, `codacy-cloud-cli`, `codacy-code-review`, `configure-codacy`, `configure-codacy-cloud`, and `setup-coverage`. The first two work through Codacy command-line tools, the third deals with pull request reviews, the two `configure-` skills adjust Codacy configuration, and the last one sets up test coverage reporting for a repository.